What keeps the model behind an API request from being swapped out over time? The answer is the Claude model ID named in the request. For as long as that ID exists, the underlying model it refers to does not change, since each ID identifies one pinned version. An application that sends `claude-sonnet-5` has this guarantee. One that sends a convenience alias, which the Claude API accepts for some earlier models, falls outside it, because only model IDs are covered.